**Some of my Claude resumption tokens are far longer than others. Is that a bug?**

That's expected. In the Resumable Messages beta (header `resumption-2026-10-08`), the token for continuing a stopped turn grows with the incomplete block, meaning the block that was unfinished at the stop. Don't keep it in a database column or a header that has a size limit. Its size also matters when you send it back, because the token counts toward the request size limit; on a cloud platform, that's the platform's own limit. If the resuming request wouldn't fit within the request size limit or the context window, the response comes with no token at all.